`BetaManagedAgentsBedrockSystemMessageEvent` is a mid-conversation system message event that can appear in the `data` array returned by the beta Send Events endpoint for Claude Managed Agents sessions on Amazon Bedrock. It carries system-role content, which is appended to the session as a `role: "system"` turn. A request may hold at most one system message, as its final event, immediately after the `user.message`, `user.tool_result` or `user.custom_tool_result` that it accompanies. Only models that accept mid-conversation system messages support it.